**Seat tiers from IdP groups and welcome emails from directory sync**

When directory sync (SCIM) adds someone to a Claude organization, that person may or may not get a welcome email, depending on the admin setting "Send a welcome email to new members". Separately, "Assign seat tiers to IdP groups" decides whether a member's seat tier comes from their identity provider groups. Both states can be read with the Claude Compliance API call `GET /v1/compliance/organizations/{organization_id}/settings`, where the email choice is `scim_welcome_email_enabled` and the seat tier choice is `sso_seat_tier_assignment_enabled`.